**`TryPickMessageStop` not found in the C# SDK**

*I wrote `streamEvent.TryPickMessageStop(...)` to detect the message stop event in a Claude API stream, and it won't compile. Am I missing a using directive?*

Your imports aren't the cause. `RawMessageStreamEvent`, the streaming event type in the Claude API C# SDK, has no `TryPickMessageStop` method. The one you want is `TryPickStop`. TryPick method names on this type drop the `Message`/`Raw` prefix, which also gives `TryPickStart` and `TryPickDelta`.

A separate method, `TryPickContentBlockStop`, covers the stop of a content block, so don't substitute it by accident. If your goal is to read the stop reason or usage, the SDK-built final `Message` has both, available through `await client.Messages.CreateStreaming(parameters).Aggregate()`.